While cleaning up a bike-rental support bot, a new developer finds two similar strings in different modules, `claude-haiku-4-5` and `claude-haiku-4-5-20251001`, and suspects one is a typo. Both are valid identifiers for Claude Haiku 4.5 on the Claude API. The first is the alias, the short name, and the second is the full ID, which carries a date suffix. Aliases are the form to use wherever one is available, so he can standardize both modules on `claude-haiku-4-5`.

Claude Haiku 4.5 is Active, with a 200K-token context window and 64K max output tokens. The bot's history-trimming code should respect those two figures, which are lower than the 1M context and 128K output of every other current recommended Claude model.